**Turning on Allow Claude Code to sign in with the browser instead of the Entra broker**

**Allow Claude Code to sign in with the browser instead of the Entra broker** lets Claude Code in the terminal use browser sign-in on a connection whose sign-in flow is `broker`. It appears only when another switch is on. Go to **Organization settings > Products > Claude Code** and turn on **Allow sign-in from Claude Code in terminals and IDEs**. Then turn on the browser switch that appears and click **Save changes**.